For a budget meeting, the engineering manager of a translation agency's quoting tool wants one rough indicator of how speedy a Claude model is. The developer has been timing a few requests with a stopwatch script and isn't sure which established term covers such a broad measure.

The term is baseline latency. It is the time the model takes to process the prompt and generate the response, leaving input and output tokens per second out of consideration. What it offers is a general idea of the model's speed, which is the level of detail the manager asked for.

A second measurement answers a different question. Time to first token (TTFT) runs from sending the prompt until the model generates the first token of its response, and is particularly relevant with streaming. For the broad picture, the developer reports baseline latency and labels it as a general gauge.